**How a Claude Tag bug-fix prompt works**

A Claude Tag bug-fix prompt is a Slack message addressed to `@Claude`. You paste it in the channel or thread where the bug lives. Claude then works on it in an isolated workspace, posts progress in that thread, and delivers the result there too. The prompt determines what the result is. It can be a draft pull request (a proposed code change opened for review), a root-cause writeup, or a standing watch that triages new reports as they arrive.